A warehouse-robotics team's attempt to remove a Slack channel through Terraform fails, although deletion protection is already off. Nobody ever switched Claude on in that channel directly; the channel takes its value from the workspace.

That inherited value is a likely cause. The Claude Tag API, in beta for Claude Enterprise organizations only, usually refuses a channel removal while Claude is on, even when it is on by inheritance. Omitting `enabled` lets the inherited value apply, so the channel needs an explicit `false`.

In the first of the two applies that a removal takes, the `anthropic_beta_claude_tag_slack_channel` resource from Anthropic's Terraform provider should contain both lines:

```hcl
deletion_protection = false

settings = {
  enabled = false
}
```

After `terraform apply`, the team deletes the resource block and applies again. One exception exists: with a restricted compliance configuration, removal works while Claude is on, and `enabled` stays unchanged.